**Seeing every open corrective action**

Listing all open corrective actions requires knowledge that no individual skill run holds, since a run deals with just one nonconformance report (NCR). The claude-for-manufacturing plugin in Anthropic's claude-plugins-official repository solves this by having runs accumulate their results. Every NCR run, and every run drafting an 8D investigation, deposits a row in a database that belongs to the register. The shape of that deposited row is defined by the quality register record contract.